A Federal-Wide Assurance (FWA) is issued by the Office for Human Research Protections (OHRP), and the NIH/FDA clinical trial protocol template says that each engaged institution must have a current one. The template, which Anthropic's clinical-trial-protocol skill bundles, adds a second duty. Each institution must provide the protocol, the associated informed consent documents and the recruitment materials for review and approval by an appropriate Institutional Review Board (IRB) or Ethics Committee (EC) registered with OHRP.